**HTTP verbs in the Claude Managed Agents API: environments, resources and threads**

Developers used to `PUT` or `PATCH` for edits need one adjustment with Claude Managed Agents (beta header `anthropic-beta: managed-agents-2026-04-01`): environments and session resources are updated with `POST` to the object's own path.

Environments, which sessions reference, show the full pattern. On the collection path `/v1/environments`, `POST` creates an environment and `GET` lists them. On the item path `/v1/environments/{environment_id}`, `GET` returns the details, `POST` updates, and `DELETE` deletes. That last operation, DeleteEnvironment, answers with HTTP 204, so a client that accepts only 200 would misreport a successful deletion.

Session resources, the items attached to a session such as a `file` or a `github_repository`, follow the same layout one level deeper. `GET /v1/sessions/{session_id}/resources` lists what is attached. The item path takes three verbs:

```
GET    /v1/sessions/{session_id}/resources/{resource_id}
POST   /v1/sessions/{session_id}/resources/{resource_id}
DELETE /v1/sessions/{session_id}/resources/{resource_id}
```

In order, these fetch one resource, update it, and remove it from the session.

Archiving is a separate action, expressed as a `POST` to a path that ends in `/archive`. A session thread, which is one subagent's event stream in a multiagent session, is archived with `POST /v1/sessions/{session_id}/threads/{thread_id}/archive` (ArchiveThread). The Python and TypeScript SDKs expose it as `client.beta.sessions.threads.archive`.

The SDK method names spell out the intent that the verb alone does not: `client.beta.environments.create` and `client.beta.environments.update` both send `POST`, and the presence of `{environment_id}` in the path tells them apart.